An open-source maintainer named Beatriz receives a pull request that adds many lines to her Claude Code plugin's settings file. It spells out the location of folders that already sit in their usual places and pastes in a long block of event-handler configuration. She wants grounds for asking the contributor to cut it down.

The plugin-structure skill in Anthropic's plugin-dev plugin recommends a minimal manifest, which means keeping `plugin.json` lean. It gives three practices: specify custom paths only when necessary, rely on auto-discovery for standard layouts, and use inline configuration only for simple cases.

Auto-discovery is Claude Code's automatic loading of components from standard locations such as `commands/`, `agents/` and `skills/`, so those folders need no entry. Beatriz asks the contributor to remove the redundant paths and move the long inline block to `hooks/hooks.json`.